An Owner of a Claude organization on a Team or Enterprise plan may be able to see a member's personal GitHub account. This happens through account linking. When the member connects GitHub in the browser to use Claude Code cloud sessions, Claude can link the GitHub accounts that member owns to the organization, and Owners can view the linked accounts. Linking covers the owned accounts that have one thing installed: the Claude GitHub App.